**New facts mid-conversation go after what was already sent**

An agent on Claude Fable 5.1 moves to another directory partway through a Claude API conversation. Rewriting the system prompt would invalidate later `thinking` blocks under preserved thinking, which requires sent history to match on replay. A new appended message carries the update safely: "Primary working directory: /repo/worktrees/x (was /repo)". Earlier content stays untouched and the transcript remains the source of truth. All append-only recipes for preserved thinking share this principle of adding at the tail and never writing into the head.